# Self-test: limits and errors of the Claude advisor tool

Background: the advisor tool (beta, type `advisor_20260301`, Messages API) lets an executor model consult an advisor model mid-generation. Try each question before reading its answer.

**1. A tool definition sets `max_uses` to 2, and the executor makes a third and a fourth advisor call in the same turn. What comes back?**

Both calls return an `advisor_tool_result_error` with `error_code` set to `max_uses_exceeded`. Once a turn reaches the cap, every further advisor call in that turn gets this error. One exception: when a turn is resumed with a resumption token (Resumable Messages, beta), `max_uses` is counted for each request.

**2. Does any parameter limit advisor calls over a 40-turn conversation?**

None does. Count the calls in your own code and take the advisor out of `tools` at your ceiling. Old `advisor_tool_result` blocks can stay in the history, and the `advisor-tool-2026-03-01` header must still be sent. With thinking blocks in the history, the request can get a 400 error unless `thinking.block_binding.prefix_mismatch_behavior` is `"drop_block"` (beta, header `thinking-binding-controls-2026-08-01`).

**3. Your counter hits its ceiling just as a response pauses with an advisor call pending. Can the next request omit the tool?**

It cannot. The API returns a 400 `invalid_request_error`, since the pending `server_tool_use` block would have no tool definition to run against. Keep the tool until the call has run.

**4. Late in a long session, advisor results carry `prompt_too_long`. What happened?**

The transcript outgrew the advisor model's context window.

**5. How does `model_not_found` differ from `unavailable`?**

The first is specific: the configured advisor model is not available. The second covers any advisor failure that no other code describes.